**I want to hand out Claude Code keys to my team, but the Console won't let me create one in the Claude Code workspace. Also, what happens to a key when someone leaves?**

You can't create keys by hand from the Console in that workspace. The Claude Code workspace is the one Anthropic creates automatically for Claude Code traffic, and Claude Code mints a per-user API key there when a person signs in. Have each teammate sign in to Claude Code with their Claude Console account instead.

As for departures, a Claude Code key depends on its owner's membership. Remove the owner from the workspace or from the organization, and the key stops working. That behavior differs from a workspace key.